Two squads at a grocery delivery company each keep test-writing instructions called `test-style` in their own GitHub repositories. The shared agent also carries a company-wide set with that name. A developer about to mount both repositories assumes one copy will overwrite the others and starts planning renames.

In Claude Managed Agents, nothing is overwritten. These instructions are skills, and they reach an agent in two ways: attached through the agent's `skills` array, or discovered in the root `.claude/skills` directory of a repository mounted through the `github_repository` resource. The two routes coexist. If a repository skill shares a name with an attached skill, or with a skill from another mounted repository, both are available, and each is announced to the agent with its own path.

The developer can mount both repositories at session start without renaming anything. The repository route works in cloud sandboxes only.